**Does Claude Desktop send crash reports and analytics to Anthropic, and could a user's prompt end up in one?**

Under the Enterprise Admin Console, Anthropic stores two kinds of Claude Desktop telemetry unless you turn them off on the **Telemetry & updates** page. Essential telemetry means crash and error reports, and non-essential telemetry means product analytics. Both are on until you turn them off, and neither contains prompt or response content.

One more condition applies to crash and error reports. In Claude Desktop 20.3155.0 or later, the app sends none of them if your organization has certain data terms, such as zero data retention.